**Sharing the /competitor-comparison skill**

A custom Claude skill such as `/competitor-comparison`, saved from a finished competitive comparison task in Claude Cowork, carries your positioning, your deck template and your matrix columns. It can be shared with teammates. Once they have it, product marketing (PMM), sales enablement and the field work from those same standards and answer the same competitor question the same way.